Broken Link Checker, a Claude marketplace plugin for finding a website's broken links and missing images, includes two components. The first is Pagespool for Broken Links, which connects to `api.pagespool.com`. The second is named `broken-link-checker`. Both appear under the "What’s included" heading on the plugin's marketplace listing.